Rafael wrote a nightly cleanup job for a data analytics team: it deletes idle machines and hands their names to new ones. One evening an analyst sends Claude Code a message in Claude Desktop while her machine is unreachable, then goes home.

Her machine came from an `sshHostCommands` entry, the setting that lets Desktop run a team's tool to create a machine and connect over SSH. Desktop can connect on its own to such a machine, with nobody at the computer. If Rafael's tool gives the old host name to a new machine, the message she sent while the host was unreachable can go to that new machine.

Users should therefore stop using a machine in Desktop before the tool deletes it: archive its sessions, replace the machine or remove the entry if it is the entry's newest machine, delete remaining connections, and restart Desktop.